Who accepted an invitation to a Claude artifact from outside the organization, and what access did it give them? Anthropic's Compliance API answers both questions in a single activity returned by `GET /v1/compliance/activities`, whose type is `claude_artifact_invite_accepted`. The accepting account is identified by a tagged user ID in `invitee_user_id`. The level of access that comes with the invitation, for example `reader`, is given in `role`.